Readers of the claude.com article "Building agents: When to fold subagents into your main agent loop" have a code companion to work with. That companion is a starter kit for taking a multi-agent system toward one agent loop with skills and tools loaded on demand. Anthropic published it on GitHub as the single agent loop kit, in the repository anthropics/single-agent-loop-kit.